**Getting a copy of data with "Start fresh"**

"Start fresh," the Claude Enterprise domain claim option that closes a personal account without moving its data, allows two ways to keep a copy. Beforehand, sign in to the personal account, open Settings > Privacy, export, and download the file. Afterward, pick "Download your data" to receive an emailed link once the account closes; it expires after 24 hours and may work only once. Claude for Teachers and FERPA-covered accounts don't get that link. Neither copy contains artifact files or original uploads. Exported data is for personal records only and can't be imported into the organization's workspace.